**Q: Do I have to pick one effort level for an entire job on Claude Fable 5.2, or can different stages use different ones?**

Different stages can use different levels. A Claude Fable 5.2 workflow might use `medium` effort while you plan and iterate with the model, then switch to a higher level for the long part that runs unattended. That lines up with what the levels suit: `medium` for interactive work and `high` for long unattended runs.

To switch inside one conversation and keep the prompt cache, use per-message effort, a beta feature that needs the `mid-conversation-output-config-2026-07-01` header and isn't on every platform. Without it, send a new top-level `effort` value on the next request, which can invalidate the cached messages.